A podcast producer records guest interviews over Zoom and asks her developer to download the written record of each one automatically.

According to the Zoom plugin's AI Companion Integration guide, in Anthropic's `knowledge-work-plugins` repository, transcripts are accessed through the Cloud Recording API with `GET /v2/meetings/{meetingId}/recordings`. The guide's example filters the response's `recording_files` by `file_type`:

```javascript
const transcriptFiles = data.recording_files.filter(
  file => file.file_type === 'TRANSCRIPT' || 
          file.file_type === 'CC' ||
          file.file_type === 'SUMMARY'
);
```

It then fetches each file's `download_url`, sending the same bearer token:

```javascript
const transcriptResponse = await fetch(file.download_url, {
  headers: { 'Authorization': `Bearer ${accessToken}` }
});
```

How the download is read depends on `file_extension`. A `VTT` file is read as text with `transcriptResponse.text()`, and a `JSON` file is parsed with `transcriptResponse.json()`.